`isSupportSimulive`, `disableVoIP` and `disableReport` are the three feature toggles of `ZoomMtg.init()` whose default is `false` in the Zoom Meeting SDK Web Client View, the full-page Zoom interface driven by the `ZoomMtg` global object. The first enables Simulive, the second disables VoIP and the third disables the report feature. All three are booleans, as listed in the Zoom plugin's `zoom-meeting-sdk-web-client-view` skill.

```javascript
ZoomMtg.init({
  leaveUrl: '/meeting-ended',
  isSupportSimulive: false,
  disableVoIP: false,
  disableReport: false
});
```